**Why is Claude Code's first reply so sluggish whenever I come back from a long break? It's fast while I'm working.**

The prompt cache expired while you were away. Claude Code relies on cached prefixes, the already processed start of each request, and these lapse after a stretch of inactivity. Every request that hits the cache restarts the timer, which is why steady work keeps it warm. Once the gap is long enough, the next request has to recompute the whole input and set the cache up again. That rebuild is what makes the first turn after stepping away noticeably slower.